**How do I tell Claude to condense just the start of a conversation, and how do I know it really did? Python SDK.**

Pass only the messages you want summarized and add `compaction={"type": "summarize"}`. On-demand compaction is in beta on the Claude API. Here `history` holds two user/assistant exchanges, and the slice leaves the second one out:

```python
import anthropic

client = anthropic.Anthropic()
MODEL = "claude-fable-5-1"
BETAS = ["compact-2026-09-04", "thinking-binding-controls-2026-08-01"]
SYSTEM = "You help plan a recipe app's release. Keep answers short."
THINKING = {
    "type": "adaptive",
    "block_binding": {"prefix_mismatch_behavior": "error"},
}

summary = client.beta.messages.create(
    model=MODEL,
    max_tokens=16000,
    system=SYSTEM,
    betas=BETAS,
    thinking=THINKING,
    messages=history[:2],
    compaction={"type": "summarize"},
)
if summary.stop_reason != "compaction":
    raise SystemExit(f"No summary: {summary.stop_reason}")
```

The `stop_reason` is your confirmation: any value other than `"compaction"` means no summary was produced. Keep `system` identical to the earlier requests so the second exchange's thinking can stay valid.